# Reading a `#[Constrained]` Attribute One Argument at a Time

In the Anthropic PHP SDK, `#[Constrained]` adds rules to a property of a structured outputs model. Structured outputs is the stable Claude API feature for schema-shaped JSON responses, supported on models including Claude Opus 5.6 (`claude-opus-5-6`). An attribute is best read argument by argument, because its arguments do not all travel to the same place.

| Group | Arguments | Treatment |
| --- | --- | --- |
| API-enforced | `description`, `format`, `const`, `itemClass`, `minItems` (0 or 1 only) | Sent in the schema |
| SDK-validated | `minimum`, `maximum`, `multipleOf`, `minLength`, `maxLength` | Removed from the sent schema, appended to the description, validated against the response |

Consider an attribute that draws on both rows:

```php
#[Constrained(description: 'Age in years', minimum: 0, maximum: 150)]
public int $age;
```

`description` belongs to the first row and is sent in the schema. The bounds 0 and 150 belong to the second, so the SDK appends them to "Age in years" and tests the returned age against them.

The next two attributes sit entirely in the first row:

```php
#[Constrained(format: 'email')]
public string $email;

#[Constrained(itemClass: Address::class, minItems: 1)]
public array $addresses;
```

The email format is part of the schema the API receives, which is why the API enforces it, just as it would a `const`. For `$addresses`, `itemClass` names the element type, where `Address` is another class implementing `StructuredOutputModel`, and `minItems: 1` demands at least one `Address` object. That 1 is also the ceiling for this argument, since `minItems` is limited to the values 0 and 1.